**Claude Code account requirements**

Claude Code requires an account of one of these types: Pro, Max, Ultra, Team, Enterprise, or Console. The free claude.ai plan does not include access to Claude Code. A third-party API provider is another way to use it, with examples including Amazon Bedrock, Google Cloud's Agent Platform, and Microsoft Foundry.